**I'd like to wipe my Claude Academy history but keep using Claude. Do I have to close my whole account? And does this clear my old Skilljar records too?**

Your Claude account can stay. In Claude Academy, click your avatar in the top right, choose Settings, then choose "Delete your Academy data".

Be sure before you do it, because the deletion is permanent. It removes your enrollments, progress, activity, quiz attempts, and completion badges, and any badge links you've shared stop working.

Skilljar, the platform behind Anthropic's old course site, is separate. Deleting your Academy data doesn't change anything there.